An operations manager at a logistics company on a Team plan wants developers to use Claude Code inside the Claude Desktop app, but she would like to hold off on a few related features until the team has tried the basics. Her first thought was an all-hands email listing what to avoid.

The admin settings console at https://claude.ai/admin-settings/claude-code has organization-wide toggles for this, available to Team and Enterprise organizations:

- **Desktop** controls whether users can access Claude Code in the desktop app.
- **Cloud sessions** enables or disables cloud sessions.
- **Remote Control** enables or disables Remote Control.
- **Mobile simulators**, where the toggle appears, turns off the iOS Simulator pane and Claude's simulator tools.

She leaves **Desktop** on and switches off the others. In Enterprise organizations with HIPAA enabled, **Desktop**, **Cloud sessions** and **Remote Control** start off by default.